Two people at a catering company disagree. The manager wants calls to suppliers placed with no programming at all; the company's developer wants her own code to steer each call. Both want a written record afterward.

AgentPhone, a connector in the Claude marketplace, supports both approaches. It can place calls with a built-in AI that holds the conversation, or the calls can be driven by the user's own webhook, an address on the user's server that receives events. It also provides full transcripts, which answers the shared need for a record. The connector's listed call tools include:

```
make_call
make_conversation_call
get_call
list_calls
```

The manager can rely on the built-in AI while the developer uses her webhook.